**ZDR is part of what we sell to end customers. My plan is to link our cloud accounts to Anthropic this week and sort out which traffic qualifies afterward. Is that order fine?**

Reverse it. A company that offers its end customers zero data retention (ZDR) should plan how to separate eligible traffic before it links anything in Anthropic's Verification Portal. "Anything" covers every cloud account, whether it is an AWS account, a Google Cloud project or an Azure subscription. Offering ZDR to end customers is also one of the cases in which you contact your Anthropic account team before linking. Do the planning and have that conversation first, since a link is not something you can undo yourself.